**Q: How do I get JavaScript-style logs and errors out of a tab with the Claude Messages API browser toolset, and what does it mean if nothing comes back?**

The `read_console` tool returns console output, covering log entries, errors and warnings, with one line per entry. Two limits define what it includes: output accumulated since the driver attached to the tab, and since the last read. Entries returned by an earlier read fall outside that window, as does anything from before the attach. An empty result therefore needs care. For a tab that predates the attach, an empty result does not mean there was no traffic. The input takes an optional `tab_id`.